**Q: I learn best from working JSON. What does an MCP elicitation field look like when users may choose one or two colors, each shown by name?**

Here is a `TitledMultiSelectEnumSchema`, which the Model Context Protocol (MCP) schema, version 2026-07-28, provides for `elicitation/create` form fields with multiple selection and a display label per option:

```json
{
  "type": "array",
  "title": "Color Selection",
  "description": "Choose your favorite colors",
  "minItems": 1,
  "maxItems": 2,
  "items": {
    "anyOf": [
      { "const": "#FF0000", "title": "Red" },
      { "const": "#00FF00", "title": "Green" },
      { "const": "#0000FF", "title": "Blue" }
    ]
  },
  "default": ["#FF0000", "#00FF00"]
}
```

`minItems: 1` and `maxItems: 2` express the "one or two" rule. The options live in `items.anyOf`, with the value in `const` and the label in `title`. The `default` array lists the values for Red and Green.